# Briefing: permanent deletion in the Compliance API's chat endpoints

Two of the chat endpoints in Anthropic's Compliance API use the DELETE method. Both are destructive operations, and neither can be undone. They differ in how much they remove.

**Delete chat has the wider reach.**

```
DELETE /v1/compliance/apps/chats/{claude_chat_id}
```

A call to this endpoint permanently removes the chat together with all of its associated messages and files. The messages and files are part of the deletion, so the loss extends beyond the chat record itself.

**Delete file targets one file.**

```
DELETE /v1/compliance/apps/chats/files/{claude_file_id}
```

Here the thing permanently deleted is the specific file named by `claude_file_id`. The narrower scope does not make it reversible.

**What confirms a chat deletion.** The response for deleting a Claude chat is the `ChatDeleteResponse` object, which has three fields:

- `type` is an optional constant string that confirms the deletion. Its value, and its default, is `"claude_chat_deleted"`.
- `claude_chat_id` is a string holding the ID of the Claude chat that was deleted.
- `id` is a deprecated string that always matches `claude_chat_id`.

Code that handles the response should read `claude_chat_id` in place of `id`. Because the two fields always hold an identical value, switching from one to the other does not change the ID that the code receives.